**Rebuilding the slide order by hand every time**

Nadia is a marketing coordinator at an accounting software company. Her sales team is used to the comparison slides from last quarter: the order of the sections and the way they are worded. Whenever she gets a fresh draft, she spends an afternoon rearranging and rewriting it to feel familiar.

Claude Cowork can take the earlier deck as a template. Nadia drops last quarter's file, such as `comparison-Q1.pptx`, into her working folder, which is the folder on her machine that she gave Claude access to in the Claude desktop app. It sits beside the competitor's pricing page, the datasheet and her positioning doc. When she asks for the new competitive comparison, Claude matches the slide structure and tone of the older deck, and it writes the new PowerPoint deck back to that folder along with the Excel matrix.